**Can I work out what a latency test will cost before I run it?**

*I want to time a prompt change against the Claude API, but my team lead wants a dollar figure first. Is there a way to get one without making calls?*

Yes. Timing a change against the live Claude API spends real money, since the test requests are billed, but the estimate needs no billed calls. Take token counts from your application's logs (the `usage` objects recorded per call) or, if you have no logs, from the code that builds the requests. Combine those counts with current Claude API pricing, looked up live. In Claude Code's `/claude-api latency-optimize` workflow, this expected cost is stated before the first billed run, and a figure marked "estimated" is an acceptable first answer.